Expanding the scope of the Model Context Protocol's Skills Over MCP Working Group (WG) takes approval from Core Maintainers, and admitting a WG Member depends on WG Member sponsors. Scheduling meetings, ranking proposals inside the group, and triaging or closing in-scope SEP proposals need no such sign-off, although SEP triage and closure must come with a documented rationale. Those autonomous decisions belong to the WG Leads.